# Troubleshooting: the Claude Agent SDK cost total looks too low

These entries cover `total_cost_usd`, the client-side cost estimate on result messages from `query()` in the TypeScript and Python SDKs.

### The total shrank partway through a streaming input call

In streaming input mode, one call carries many user turns. If the app sent `/clear`, the final result covers only the turns after the last reset. Recover the full amount by taking the last result before every `/clear`, each of which holds the total since the previous reset, and adding those to the final result. Leave out all other results, the `/clear` turn's own among them, because later ones supersede them.

### The last result reports zero

The final result of a session crash may carry the field zeroed. A call can yield several results, each with the call's running total, so use the last value that isn't zero. An ordinary error result carries the field just as a success result does.

### Background subagent spend is missing

In single message input mode, Claude Code waits at the end of the final turn for background subagents still at work. If it stops them before they finish, for instance on reaching the wait cap, `total_cost_usd`, `duration_api_ms` and `modelUsage` (`model_usage` in Python) can omit their spending after that turn. Subagents that complete are included in the last result.

### No cost appeared at all

Connection failures and process failures produce no result message, so there is no value to read. This differs from an error result in a single-shot `query()`: the SDK yields that result to the loop and only then throws in TypeScript or raises in Python.